Claude Opus 5 and Claude Fable 5.2 share their Messages API and tool use patterns, and several limits and features stay the same across a migration from the first to the second:

- Context window: 1M tokens
- Maximum output: 128k tokens
- Prompt caching minimum: 512 tokens
- Mid-conversation system messages

The restrictions on prefill and on sampling parameters also continue to apply on Claude Fable 5.2.